**I switched web fetch to `"response_inclusion": "excluded"` to save tokens, but my usage numbers didn't move. Bug?**

No bug: that setting has no effect on token usage. On the Claude API's web fetch tool (`web_fetch_20260318` or later), `"excluded"` removes nested `server_tool_use` and result block pairs from the response when a completed code execution call in the same response consumed the fetch. Claude wasn't reading those blocks to begin with. What it reads is the output of the code, so dropping the blocks changes only what you receive.

To lower tokens, use features built for that purpose. Dynamic filtering, in which Claude's code filters fetched content before it reaches the context, reduces consumption, and `max_content_tokens` truncates long text content.